**Mentoring conversation: moving a Terraform setup from a laptop to CI**

*Ravi has been managing Claude Managed Agents with the Anthropic Terraform provider (beta) on the Claude API, and asks Ines how to automate it.*

**Ravi:** Locally I signed in with `ant auth login` and Terraform picked that up. What does the pipeline use?

**Ines:** That sign-in is the right method at a terminal. A pipeline uses a Workload Identity Federation profile, and the job selects it by setting `ANTHROPIC_PROFILE` to the profile's name.

**Ravi:** Wouldn't an API key be quicker?

**Ines:** It's the last option, for when neither the federation profile nor `ant auth login` works. If you do end up with one, never write it into the provider block. The same goes for tokens, since a saved plan would contain them.

**Ravi:** The job manages agents, environments and vaults. Which scope does its profile need?

**Ines:** Those are Managed Agents resources, so the credential must act in one workspace. For federation, that's the `workspace:developer` scope. A plain login, a workspace-scoped key, or an unscoped key with `workspace_id` set would meet the same requirement.

**Ravi:** Next quarter a pipeline should also manage workspaces and service accounts.

**Ines:** Those are organization resources. In a pipeline they call for a federation rule with the `org:admin` scope, aimed at a service account whose `organization_role` is `admin`.

**Ravi:** The provider has `anthropic_federation_rule`, so I could declare that rule in Terraform.

**Ines:** Not that one. A rule with the `org:admin` scope can be created only in the Claude Console.